**Q: Help, I'm stuck. Every time I authorize my MCP server in the browser, Claude Code asks me to authenticate again. What should I try?**

You're in an OAuth authentication loop, and the authentication reference in the plugin-dev toolkit's mcp-integration skill recommends three checks for it. First, clear the cached tokens by signing out and signing back in. Second, check the OAuth redirect URLs. Third, verify the OAuth configuration of the MCP (Model Context Protocol) server itself. The sign-out step fits how Claude Code stores these tokens, since the same reference says they are cleared on sign-out.